**Q: I assumed Claude Code group configurations layer on top of the organization-wide settings, so I only listed the differences for each group. Is that right?**

No, and those groups would lose the settings you left out. Group configurations, an Enterprise plan option in server-managed settings (unavailable for now with HIPAA enabled), don't merge with the organization-wide configuration or with one another. Each must contain every setting that its group should have.

For a restriction that covers all members, repeat it in every group configuration and in the catch-all, the configuration for members who match no group configuration. For example, this block would have to appear in each one:

```json
{
  "permissions": {
    "disableBypassPermissionsMode": "disable"
  }
}
```